**Newcomer question: why would anyone need the fingerprint of a tunnel's certificate authority? I saw it in our Claude Enterprise MCP tunnel handover notes and it seems like busywork.**

It answers one practical question: which of the certificate authorities (CAs) shown under **Certificates** on the tunnel's page is the one a particular install relies on. You print a 64-character hexadecimal SHA-256 value on the install and look for the matching CA on that page.

The match matters most just ahead of a revocation. The moment a CA is revoked, requests fail on any install still using it, and they stay broken until an Owner adds it again or you replace it. Collect a fingerprint from every install first. On releases before 3.0.0, get it from your Anthropic account team and revoke no certificate until then.